# Where a Claude Tag setting comes from: the `sources` block

The Anthropic Terraform provider, which is public beta software, includes a data source named `anthropic_beta_claude_tag_slack_workspaces`. It returns Claude Tag's Slack workspaces in a list called `items`. Each item has a `settings` object that holds values and a `sources` object that says, for each setting, which settings level the value comes from.

Two members of `sources` are `items.sources.model` and `items.sources.reply_mode`. The first reports where a workspace's `model` value in `settings` comes from, and the second does the same for `reply_mode`. Both blocks are read-only, and both contain the same six nested attributes: `default`, `slack_channel`, `slack_default`, `slack_grid_channel`, `slack_parent_channel` and `slack_workspace`.

These six levels fall into two groups. The nested schemas for `default` and `slack_default` list no attributes at all. The remaining four, `slack_channel`, `slack_grid_channel`, `slack_parent_channel` and `slack_workspace`, each carry identifiers.

The `slack_workspace` level has a single read-only string, `slack_workspace_id`, which is the workspace's identifier and begins with `slws_`. This level looks the same under `items.sources.instructions`, `items.sources.model` and `items.sources.reply_mode`.

A different field shares that name. The data source also accepts an optional top-level argument called `slack_workspace_id`, which takes Slack's identifier for one workspace, as found in the workspace object's `slack.workspace_id`, and not the workspace's `id`. The nested `slack_workspace_id` inside a `slack_workspace` source level is the `slws_` identifier instead.